`claude-opus-5-6` is the full model ID for that model on Claude Platform on AWS. The service uses the bare first-party strings, such as `claude-opus-5-6` and `claude-sonnet-5-6`, with no provider prefix. The `anthropic.` prefix belongs to Amazon Bedrock and should not be added. A Python request looks like this:

```python
from anthropic import AnthropicAWS

client = AnthropicAWS()
client.messages.create(
    model="claude-opus-5-6",
    max_tokens=1024,
    messages=[{"role": "user", "content": "Hello"}],
)
```